**Code review: a Python settings module for Claude Opus 4.8**

The pull request adds this file:

```python
# Pinned snapshot, supported forever
MODEL_IDS = {
    "claude_api": "claude-opus-4-8",
    "bedrock": "claude-opus-4-8",
}

# Copied from memory of how the Claude apps describe themselves
APP_PROMPT_NOTES = "..."
```

**Comment 1, on the `bedrock` entry.** This ID is wrong for Amazon Bedrock. Claude Opus 4.8 is `claude-opus-4-8` on the Claude API, `anthropic.claude-opus-4-8` on Amazon Bedrock, and `global.anthropic.claude-opus-4-8` on Amazon Bedrock (bedrock-runtime). Please correct the value.

**Comment 2, on "pinned snapshot".** The comment asserts what kind of identifier this is without support. How Claude model IDs, aliases and pinned snapshots work is explained on the Claude Platform page "Model IDs and versioning": https://platform.claude.com/docs/en/about-claude/models/model-ids-and-versions. Check the claim there and link the page in the file.

**Comment 3, on "supported forever".** Claude Opus 4.8 is a legacy model with the status Active (legacy), and its retirement commitment is "not sooner than May 28, 2027". That date is a lower bound on retirement and does not promise permanent support. Lifecycle status and retirement commitments for all Claude models are collected on the "Model deprecations" page, https://platform.claude.com/docs/en/about-claude/model-deprecations.

**Comment 4, on `APP_PROMPT_NOTES`.** Nobody needs to reconstruct this from memory. Anthropic publishes the system prompt that Claude Opus 4.8 runs with on claude.ai and the Claude apps, in the system prompts release notes: https://platform.claude.com/docs/en/release-notes/system-prompts/overview#claude-opus-4-8. Remove the constant and cite that text.

The revised file:

```python
# Claude Opus 4.8 (legacy): retirement not sooner than May 28, 2027
MODEL_IDS = {
    "claude_api": "claude-opus-4-8",
    "bedrock": "anthropic.claude-opus-4-8",
    "bedrock_runtime": "global.anthropic.claude-opus-4-8",
}
```